**Q: One element in my Claude artifact looks off and I can't describe which one clearly. Quickest way to point at it?**

Use a picture. Take a screenshot of the artifact, which is the interactive app Claude built in your conversation, and circle the specific element that bothers you. Upload the marked-up screenshot to Claude with a short instruction such as "This part. Fix this." The circle identifies the element, so you don't have to name the component or explain its position in words. If a card in your bucket list app looks wrong, for example, circle that card on the screenshot and send it as your next message.